**`project_ids[]` reaches sessions from before coverage began**

`project_ids[]` on `GET /v1/compliance/apps/sessions/remote` lists sessions of a new-projects-experience project that started before the Claude Compliance API covered these projects for your Claude Enterprise organization. The unfiltered list leaves those sessions out. The filter doesn't close every gap: sessions that started before November 13, 2026 can be absent whether or not you use it.